After a rule-building session, a controller named Adaeze wants to look over the raw material Claude pulled from her company's crypto accounting platform. She asks where it was saved and what to expect.

With the `tres-erp-rule-suggestions` skill of the TRES Finance plugin for Claude Code, the fetched data goes to `data/<org_name>/` in the working directory, where `<org_name>` is the organization's name. The skill tells Claude to create five files there. `org_info.txt` holds the org name, display name and cost basis mode. `wallets.txt` lists the wallets, `chart_of_accounts.txt` lists the ledger accounts, and `existing_rules.txt` records the ERP rules already in place. The fifth, `transaction_profile.txt`, holds transaction counts and is optional: Claude skips it if the user says so. If Adaeze declined the profile, she would find only the first four files.